**Adding the Prior Auth Review skill as an individual Claude user**

*Hi! I'm pretty new to all this. I downloaded the prior-auth-review-skill ZIP and changed a few things to match how I work. How do I get it into Claude.ai just for me?*

Once you've reviewed the Prior Auth Review sample skill thoroughly and made your edits, the rest is short:

1. Open skills in Claude and select Add.
2. Choose the upload option.
3. Select the skill zip file.

Should skills or Add not appear, search Settings for "Code execution" and make sure it's on. On a Team or Enterprise plan, contact your team admin about it. Read the skill's README.md file before you use it on a request packet.